Nothing in a voice-ordering system for drive-through restaurants calls Claude Opus 4.8 first. The developer moved the main requests to Claude Opus 5.5, kept `speed: "fast"`, and considers the job finished. Claude Opus 4.8 survives in one place: it is the backup model that a request can be handed to.

That backup entry needs a look. Anthropic removed fast mode for Claude Opus 4.8 on November 30, 2026, and requests to `claude-opus-4-8` with `speed: "fast"` started to return an error. The removal also reached fallback setups, so whenever fast mode requests can fall back to Claude Opus 4.8, the `speed` setting in that model's fallback entry has to be checked.

The developer first identifies which mechanism the system uses, server-side fallback or the SDK middleware. Fallback with fast mode, in the Claude Platform documentation, says what to set for `speed` with each.